**Q: Do I have to remember to check the feeds myself in regulatory-legal, or does something keep an eye on them while I'm busy with other work?**

Something does. The regulatory-legal plugin in Anthropic's claude-for-legal repository separates interactive skills, which run when you invoke them, from scheduled agents, which run on a schedule. Its scheduled agent is reg-change-monitor. It watches regulatory feeds, filters them by the materiality threshold the plugin learned during cold-start setup, flags changes against your policy library, and posts a digest. The default cadence is weekly, or daily if the regulatory environment is active.